**Accepted and rejected keys in `ComputerToolsetConfigs`**

`ComputerToolsetConfigs`, the per-member configuration object for `computer_toolset_20260801` in the Claude Messages API, follows three rules about keys. Each member tool of the toolset is an accepted key. A member whose key is absent runs with its defaults. Any unknown key is rejected, because the object's fields are the complete set of members for that toolset version.